**I'm fairly new to the Claude API and writing in PHP. Could someone show me a complete request where the model reasons before answering?**

In the Anthropic PHP SDK, reasoning is configured with the `thinking:` named argument. Setting its type to `adaptive` turns on adaptive thinking, in which the model chooses when and how much to think. This request uses Claude Opus 5.6:

```php
use Anthropic\Client;

$client = new Client();

$message = $client->messages->create(
    model: 'claude-opus-5-6',
    maxTokens: 16000,
    thinking: ['type' => 'adaptive', 'display' => 'summarized'],
    messages: [
        ['role' => 'user', 'content' => 'Solve: 27 * 453'],
    ],
);
```

The `'display' => 'summarized'` entry asks for visible thinking text. Without it, Claude Opus 5.6 returns that text empty.